For a writing task where the arguments need to be the student's own, the student can instruct an AI study buddy, "Help me develop my own arguments through questioning." To check comprehension of a reading, the student can say, "Ask me to explain key concepts in my own words." Both lines are example study protocols for an AI learning partner, given in the AI Fluency for Students course on Claude Academy.